**Charging a Claude Code session to the data team or the platform team**

A developer whose Claude apps gateway policy covers two teams, through a pair group like `team-platform-and-data`, makes the billing decision at launch. Work for the data team begins with `claude --model data-claude-opus-4-8`, and work for the platform team uses the id `platform-claude-opus-4-8` in the same position. These ids are example names defined by the administrator, and each one routes to a team-tagged Bedrock application inference profile.